Before the holiday season, a gift-recommendation site's developer plans to pull Claude cost from November 2025 onward in a single request and chart the trend.

The Usage and Cost Analytics API (beta) sets limits that change this plan. `starting_at` must be on or after January 1, 2026, which rules out the 2025 months, and it must also fall within the last 456 days. One request can span at most 31 days, so a long trend takes a series of requests, for example one per calendar month.

Leaving out `ending_at` does not extend the range. It defaults to 31 days after `starting_at` or the current time, whichever is earlier. These rules hold for both `/v1/organizations/analytics/usage` and `/v1/organizations/analytics/cost`. A request that groups by claude.ai project or project tag has its own limits on the range, the time bucket, and `ending_at`.